**Finding a size, checksum or header mismatch in a served skill**

An MCP server developer can learn which check a skill fails by loading it in Claude Code. The failure names the size, the checksum or the header, where checksum means the `digest` and header means the frontmatter. Loading is done at the prompt with the server name and the skill name. For a skill called `pdf` on a server called `docs`, the pattern `/docs:<skill>` becomes:

```text
/docs:pdf
```